**Naming the policy that one message violated**

A caller who concludes that a flagged message is a `violation` may also say which policy category it broke, though the Claude platform's beta Compliance API does not require this. With a `no_violation` conclusion, the category should be omitted. Allowed values are the same ones that `policy_categories` accepts in the request. The field for this is `policy_category`, on the per-message conclusion object `BetaComplianceReviewVerdictParam`:

```
policy_category: optional BetaComplianceReviewViolatedPolicyCategory or null
```